Marta runs the books for a small landscaping company, and all of the crew's spending is kept in Expensify. She already works in Claude for much of the day and wants it to reach that spending data itself.

The Claude marketplace has a listing for this, named Expensify, which describes its purpose as "Search and analyze your Expensify data." The listing offers the Expensify MCP server, the component that connects Claude directly to a user's Expensify account. That direct link to the account is what Marta is looking for.

To begin, she opens the Expensify page in the Claude marketplace at https://claude.com/marketplace/plugins/expensify and selects "Add to Claude," which opens in a new tab. Once the server is connected to her account, she can ask about the company's Expensify data from Claude.